A new operations lead at a brokerage came from a company where staff looked over automated decisions the next morning and fixed any mistakes. He asks why his colleagues reject the same routine for the AI system that they are planning.

The difference is timing, according to Anthropic's October 30, 2025 article "Building AI agents for financial services." In other industries decisions can be reviewed later, but financial agents, autonomous AI systems that take actions on their own, often make choices that immediately affect customer accounts, market positions or regulatory standing. The article says that this demands fail-safe architectures. In such a design the agent is able to act quickly, yet it always stays within risk parameters that were defined in advance and that protect both customers and the institution. His team's task is to set those parameters before the agent begins acting.